**Does an empty access log prove nobody queried compliance data?**

*We saw zero `compliance_api_accessed` events last weekend. I'd like to report that nobody touched the Compliance API. Every successful call gets logged, doesn't it?*

No, and that report would overstate what the data shows. `compliance_api_accessed` is the activity type that most calls to the Claude Compliance API emit into the Activity Feed, but "most" is not "all." Some calls leave no activity behind, and that includes calls that succeed.

The activities you do see are a record of who queried compliance data and when. Their absence over a weekend, or over any other period, does not establish that no queries took place.